Before recommending any outside material to his students, a computer science instructor named Marcus checks who made it and whether it reflects how working engineers think. He is looking for an AI course for a campus club whose members build apps.

AI Fluency for Builders on Claude Academy has a clear origin that he can pass along. It was created in partnership between Anthropic, a frontier AI safety company and the maker of Claude, and CodePath. CodePath is a nonprofit reprogramming computer science education to create the first AI-native generation of builders. The course draws on research with engineers and product builders about their actual needs, concerns and aspirations for AI adoption. It is a 9-lesson course of about 3 hours, and Marcus can tell students that its examples use Claude.ai although any AI assistant will work for practice.